While setting up Claude for a hotel chain's guest-messaging bot, a developer sees a choice about where the model runs. He guesses that one option means Microsoft operates the model and the other means Anthropic does.

That guess is wrong. Claude in Microsoft Foundry has two hosting options, called "Hosted on Azure" and "Hosted on Anthropic", and Anthropic operates the service in both. What changes is the infrastructure beneath inference, the step in which the model processes a prompt and produces its reply:

| Option | Operator | Inference runs on |
| --- | --- | --- |
| Hosted on Azure | Anthropic | Azure infrastructure |
| Hosted on Anthropic | Anthropic | Anthropic infrastructure |

He picks the option when he configures the deployment, which is the model instance that his bot calls through the API. Hosted on Azure is the recommendation for most workloads.